# Reply to a support question: "Go can download my module but won't finish"

> Our Claude Managed Agents (beta) session runs in a cloud sandbox with `limited` networking. Adding a module from `go.example.com` fails with a 404 from `sum.golang.org`. What do we change?

The 404 comes from the checksum lookup. In a `limited` sandbox, `sum.golang.org` answers 404 for any module whose host is outside the list of well-known public module hosts that Anthropic maintains, and that includes modules pulled in as dependencies. Without the checksum, Go can't write the module into `go.sum`. Versions that your `go.sum` already records skip the lookup entirely.

Your fix depends on `proxy.golang.org`, which serves such modules only at versions it has already cached.

**The version is cached.** The checksum lookup is then the only failure. Leave `allowed_hosts` alone, skip `GOPRIVATE`, and have the agent run:

```bash
go env -w GONOSUMDB=go.example.com
```

**The version is not cached.** Put `go.example.com` in the environment's `allowed_hosts`, along with any other host where the module's code is stored. Then, in every session and before the fetch, have the agent run:

```bash
go env -w GOPRIVATE=go.example.com
```

Several hosts go in one value, separated by commas.

Should you end up with both settings, repeat each `GOPRIVATE` host inside `GONOSUMDB`. Either setting stops Go from verifying the module against `sum.golang.org`, so name only hosts that you trust.